For recruiting, the RocketReach connector for Claude can source candidates. Its Claude marketplace listing gives five criteria for the search: title, skills, experience, education and location. Recruiting is one of the areas that the listing says RocketReach supports, drawing on the 700M+ professional profiles it states that the service searches.